**`server.resources.limits.memory` for Managed Agents 0.20.0**

`server.resources.limits.memory` is the Kubernetes chart value that lets self-hosted Claude Managed Agents 0.20.0 keep the old limits on memory and session size. Set it to `4Gi`, outside `server.config`:

```yaml
server:
  resources:
    limits:
      memory: 4Gi
```

It's an option for clusters with a quota or policy that caps memory. The alternative is to allow 6 GiB for each server, because otherwise the server doesn't start.